**Finding where a memory store is mounted**

To work out where an agent will see an attached memory store in a Managed Agents session, start with the store's `name`. Lowercase it, then collapse every stretch of characters other than ASCII letters and digits into one hyphen, so `Customer Notes` yields `customer-notes`. That slug is the basis of the directory under `/mnt/memory/`. Memory stores are the Claude API's containers for agent memories, and their creation endpoint is in beta. For the exact path, read the memory store resource of the session: the field is `mount_path`.